**The `user.define_outcome` initial event**

`user.define_outcome` is an event that can appear in the `initial_events` of a deployment made with `POST /v1/deployments`, in the Claude API's beta Managed Agents. It defines an outcome for the agent to work toward, and the agent begins work on receipt of the event. The `description` field is the task specification, stating what the agent should produce. The `rubric` field states how to grade the outcome.

```json
{
  "type": "user.define_outcome",
  "description": "A changelog for the next release.",
  "rubric": {"type": "text", "content": "Every entry is one sentence."}
}
```